# Review comments on a Python script that reads Claude Platform admin data

The script summarizes Claude Enterprise usage, downloads Compliance API files and reports plugin versions. The reviewer flagged two fragments and one rule.

```python
label = row["model"].upper()

ids = [i for i in generated_file_ids if not i.startswith("claude_file_")]
```

**Comment 1: `model` can be null.** Here `row` is one parsed report row. On December 22, 2026, cost and usage reports from the Usage and Cost Analytics API and the Claude Enterprise Analytics API became able to return `null` for `model`, `product` and `context_window`, for data from November 1, 2026 (UTC). Calling `.upper()` on `None` raises an exception. Handle all three fields:

```python
labels = {f: row[f] or "unknown" for f in ("model", "product", "context_window")}
```

**Comment 2: drop the filter.** `generated_file_ids` holds the IDs from a chat message's `generated_files` array. The filter dodged a bug that, until December 11, 2026, made the Compliance API's generated-file download and metadata endpoints answer `claude_file_` IDs with a 400 `Invalid claude_gen_file_id format` error. A release note dated December 28, 2026 stated that the endpoints accept every ID in the array. An integration that sends these IDs needs no change, but this one skips them. Retry the IDs that failed earlier, or export the chats again and download the missing files if the IDs are gone.

**Comment 3: newest is not always served.** The script reports the latest Plugins API version of each plugin as the live one, and reads the plugin's scan result to find failed updates. Both need updating. On January 7, 2027, Git-synced updates to member-owned plugins became able to wait for a content scan while the member keeps their current version. The rollout is gradual across organizations.